To get a reply from Claude Opus 5.6 in a Python script, build a client, send a list holding one user message through the Messages API, and read the `content` attribute of the returned message. Each entry in `messages` is a dictionary with `role` and `content` keys.

```python
import anthropic

client = anthropic.Anthropic()
reply = client.messages.create(
    model="claude-opus-5-6",
    max_tokens=1024,
    messages=[{"role": "user", "content": "Write a short welcome email"}],
)
print(reply.content)
```

The library behind this is the Anthropic Python SDK, published on PyPI as `anthropic`; `pip install anthropic` adds it.